Whether trimming tokens pays off depends on what the change does to the prompt cache and to the other levers in use, so look at the net result. Anthropic saw a favorable case on an earlier Claude model: with caching enabled, tool search and image resizing reduced cost on its 20-bug-report triage job and on a variant carrying 2.6 times the tokens. To verify that your own cached prefix is intact after each adjustment, Claude Platform provides cache diagnostics.